`usage` is the object in a Claude Messages API response that reports billing and rate-limit usage. Anthropic's API bills and rate-limits by token counts. The API transforms each request into a format suitable for the model, and the model's output passes through a parsing stage before it becomes the response. As a result, the counts in `usage` don't match one-to-one with the exact visible content. For example, `output_tokens` is non-zero even for an empty string response from Claude.